**I'm just starting with Claude Managed Agents memory stores. How do I add a new memory to a store, and how do I then see everything that's in there?**

Both jobs use the same URL in the beta Memories API, and the HTTP method decides which one happens. Send `POST` to create a memory and `GET` to list the memories in the store:

```
POST /v1/memory_stores/{memory_store_id}/memories
GET  /v1/memory_stores/{memory_store_id}/memories
```

Replace `{memory_store_id}` with the ID of your memory store. Neither call takes a memory ID in the path, since the path points at the store's collection of memories as a whole and not at one memory in it.